On Monday morning a logistics-drone maker learns that Anthropic has suspended access for its entire organization. The on-call developer tries to pull up the open misuse report over HTTP, and every attempt is refused.

This is expected in Enterprise Frontier Safeguards (beta). While your whole organization is suspended, the Safety Cases API refuses your key. The way to ask for access back is to contact your Anthropic account team, quoting the ID of the Safety Case, which is the report of the potential violation.

If the Safety Case is open, it also needs a response. Besides the Safety Cases API, the other way to respond is a response file written to the bucket that holds your Safety Cases, at `review-responses/<case_id>.json` on Amazon S3. Only a valid file counts.